**Q: Setting up Claude Tag for a Slack channel. Can I look through our organization's other plugins and skills while I'm adding them?**

Yes, provided you have the right role. Claude Code 2.1.334 (December 1, 2026) improved adding plugins and skills to a Slack channel or workspace in Claude Tag admin settings: Owners and some admins became able to search the rest of the organization's library right there. It applied both when adding to a channel and when adding to a workspace. The search was given to Owners and to some admins rather than all of them, so an admin who doesn't see it may not be among those covered.